A finance systems specialist supports a team that works with Chat and Cowork unified turned on. She looks after one of their connectors and asks whether it is being used in conversations or in Cowork sessions.

`AnalyticsConnectorChatCoworkUnifiedMetrics`, in the Claude platform's organization Analytics API, describes a connector's use in Chat and Cowork unified on one day. Inside it, `chat` holds the connector's use in chat conversations and `sessions` holds its use in Cowork sessions. Each kind of use has its own object as well. `AnalyticsConnectorChatCoworkUnifiedChatMetrics` is a connector's use in chat conversations recorded while members had Chat and Cowork unified turned on, and `AnalyticsConnectorChatCoworkUnifiedSessionsMetrics` is its use in Cowork sessions recorded under the same condition. Comparing `chat` with `sessions` for a given day answers her question.